**Deleted and unset fields in `ant apply`**

`ant apply`, the `ant` CLI command (1.30.0 or later) that updates Claude API resources from files, handles an absent field according to its history. Deleting a field from a file clears it on the resource, provided the API allows that field to be cleared. Two kinds of field keep their current value: one you never set, and one the API can't clear.